**Inventory-planner skill: undated stock counts**

Anthropic's inventory-planner skill, included in its small-business plugin, warns against using a stock count that has no as-of date. Everything downstream is stock divided by velocity (units sold per day), so a two-week-old count on a fast-moving item produces a stockout date that has already passed. The skill tells Claude to ask when the count was taken, then either net out the sales made since then or request a fresh count on the fast movers, and to say which of the two it did.